Before upgrading a public library's reference chat, the developer writes a rollback plan: if Claude Fable 5.2 disappoints, open conversations return to Claude Fable 5. The question is whether patrons' half-finished research threads survive both trips intact.

Thinking blocks, which carry the model's reasoning between turns, are compatible in one direction only. Claude Fable 5.2 reads blocks from Claude Fable 5, so a thread going from `claude-fable-5` to `claude-fable-5-2` keeps its earlier reasoning. Claude Fable 5 can't read blocks written by Claude Fable 5.2, so a rolled-back thread loses that reasoning.

Rolling back to Claude Opus 5.5 instead doesn't avoid the loss. When a router or fallback hands a conversation from Claude Fable 5.2 to Claude Opus 5.5, the later turns also run without Claude Fable 5.2's thinking blocks.